# Briefing: Questions About QuickDesign's claude.ai Connector

QuickDesign's connector links claude.ai to a remote MCP server so that chats can call `quickdesign_*` tools without the `quickdesign` command-line binary (the CLI) installed. The answers below reflect the quickdesign skill in the anthropics/claude-plugins-community repository.

**Does the connector replace the CLI?**
It does not. The skill presents the MCP path as a strict subset of capabilities, intended for people who can't or won't install the CLI. For power users, the CLI / Claude Code surface remains canonical, and all existing skill rules hold there as written.

**Does claude.ai get the same credential that the CLI uses?**
The credentials are distinct. Tokens from the connector's OAuth flow are scoped to `aud: 'mcp'`, which sets them apart from the user's ordinary CLI and web JWTs (JSON Web Tokens).

**Where is the token kept?**
The skill states that the server-side copy is hashed at rest and that claude.ai's secure storage is the only place where the plaintext lives.

**What if the connection succeeds but no tools show up?**
A stale connector cache is the likely cause given in the skill's troubleshooting table. The fix is to remove the QuickDesign connector and add it back, using the URL `https://app.quickdesign.io/api/mcp`.